Audio that flows from an Office app to `pivot.claude.ai` comes from a user who is speaking to Claude for M365 rather than typing. Anthropic's server at that address carries the stream onward to Anthropic's transcription service for as long as the user is dictating, and the resulting text comes back along that route. This is the data path for the add-in's dictation feature when the user is signed in with a Claude account.